**Q: After I give Claude a long job in Slack, do I have to keep pinging it to find out if it's finished?**

Not necessarily. Claude Tag, the Slack feature where you tag @Claude to hand it a task, lets Claude check in on its own. One example is posting when a job finishes. Another is tagging you when a thread stalls.

This ability to follow up is part of what Claude Tag is, alongside working under its own identity and remembering relevant information from the channels it's in. For a task given in a channel, you can also follow along in the thread as Claude works. Claude Tag is available in beta on the Team and Enterprise plans.